# Code review: a bare toolset entry in a Claude Managed Agents config

Claude Managed Agents is a hosted agent service in which Anthropic runs the agent loop and the agent's tools execute in a sandbox. The agent under review cleans up log files that are already in its sandbox. Its config declares the prebuilt toolset like this (YAML notation):

```yaml
{type: agent_toolset_20260401}
```

**Comment 1: this entry enables more than the job uses.** The `agent_toolset_20260401` toolset holds eight tools: `bash`, `read`, `write`, `edit`, `glob`, `grep`, `web_fetch` and `web_search`. A bare entry switches on all eight, so the log cleaner gets both web tools although nothing in its job calls for them. Name each one in `configs` and disable it, rather than relying on the API default.

**Comment 2: the environment may not be holding the web tools back.** The author assumed that the environment, the reusable sandbox config, would contain web access. That depends on its `networking` setting. Only `limited` restricts `web_search` and `web_fetch`, confining them to the hosts in `allowed_hosts`. The other networking choices place no restriction on those two tools.

**Comment 3: set a permission policy for the toolset.** Give `default_config` the value `permission_policy: {type: auto}`. The server then handles each call in one of three ways: it runs a call that it judges safe, denies one that is high-risk, and pauses one that it cannot judge.

**Suggested revision:**

```yaml
type: agent_toolset_20260401
default_config:
  permission_policy: {type: auto}
configs:
  - {name: web_fetch, enabled: false}
  - {name: web_search, enabled: false}
```

The revised agent keeps the six tools `bash`, `read`, `write`, `edit`, `glob` and `grep`.